**Can the assistant change a setting on its own?**

Henrik manages change control for a lending platform team. One of his administrators wants Claude to switch an nCino setting during testing, and Henrik asks where such a change could land and whether a person gets to approve it.

The nCino MCP, which connects Claude to an nCino environment, can change feature flags or system properties. Two conditions apply. Configuration changes are limited to registered sandbox orgs, so an org that is not a registered sandbox cannot be changed this way. In addition, the tool that runs the changes is annotated as destructive, a label that lets the AI client require approval first.

The annotation makes approval something the client can require, so Henrik should confirm that the client his team uses does ask before the tool runs. He should also check that the intended sandbox is registered.